Assistant prefill, a final assistant turn in `messages` that the model continues, is rejected by Claude Haiku 5.5 with a 400 error, so each use needs a substitute that matches its purpose. A prefill that set the output format gives way to structured outputs, or to tools with enum fields for classification. One that avoided a preamble becomes a system prompt request for a direct answer. Continuations move into the user message, for example "Your previous response was interrupted and ended with `[previous_response]`. Continue from where you left off." Context reminders belong in the user turn.